Four actions apply to a legal hold in Anthropic's `litigation-legal` plugin from the claude-for-legal repository: issuing it, refreshing it, releasing it and reporting its status. The work leaves two traces, a hold notice written as a `.docx` file and updated `legal_hold` fields in the log that tracks the portfolio of matters. A single skill covers all four actions, and it is called `legal-hold`.